`upstream.tls.ca_file` gives `mcp-proxy`, the proxy in the Claude Enterprise MCP tunnel stack, the path of a CA bundle that verifies `https://` routes. It has no default, and the bundle has to be mounted in the proxy's container. The alternative is `upstream.tls.include_system_cas`, which is `false` by default. Set to `true`, it makes the proxy trust public CAs along with any CA that you added to the image. An `https://` route needs one of these two settings.

```yaml
upstream:
  tls:
    include_system_cas: true
```